Reviewing a pull request for a warehouse-inventory assistant, a tech lead asks a question the author can't answer: once this workspace is unhooked from our Google Cloud bucket, where does its new safety data go?

The pull request calls the Claude Platform Admin API and sets the workspace's `safeguards_storage` field, inside `inference_data_privacy`, to `{"type": "internal"}`. That field had named the team's customer-owned bucket for Enterprise Frontier Safeguards (EFS), which is in beta.

Two things follow. The workspace leaves EFS. And once the change takes effect, its new Sealed Safety Data goes to Anthropic-managed storage, unless the workspace returns to Legacy Zero Data Retention (ZDR).

The field covers only part of the detach. If `transcripts_storage` also names the bucket, set it to type `internal` too; with both on `internal`, Transcripts and Safety Case files from that workspace stop arriving.